**Q: Our billing team added their own `services/billing/.claude/approvals.yml`. How do I stop it from replacing a rule in our root policy?**

A: Set the `nested` key. In a Claude Approvals policy file it takes `overwrite`, `inherit`, or `bypass`. The file-level default is `overwrite`, and each rule takes the file's value unless it sets its own. `inherit` keeps your rule in force under the policy files below, such as the billing one. `bypass`, on a rule that has a `verdict`, goes further: that rule applies in place of their rules and in place of the `overwrite` rules in its own file.

```yaml
  - purpose: "A change in a .claude folder takes two people."
    paths: ["**/.claude/**"]
    nested: inherit
    verdict: { claude: comments, seats: 2 }
```

While the root file is in `observe` mode, its `inherit` rules don't count under an enforcing subdirectory file.